**Zoom plugin: bundled MCP servers**

The partner-built Zoom plugin, a Claude plugin for Zoom integrations in the GitHub repository anthropics/knowledge-work-plugins, lists two changes to its MCP (Model Context Protocol) servers in the "Unreleased" part of its changelog. One change bundled the main Zoom MCP server configuration in `.mcp.json`, the file that defines the plugin's Zoom MCP connectors. The other removed the Whiteboard MCP server from the bundled plugin surface.